**Is there a way to see how much I've used without leaving VS Code? My teammate and I seem to get different numbers in the Claude Code extension.**

Type `/usage` in the prompt box at the bottom of the Claude Code chat panel. A dialog opens with your plan usage or the session's cost.

```
/usage
```

What it shows depends on how you signed in, which could explain the difference between you two. With a claude.ai subscription, the dialog has bars for your plan limits and a breakdown of what counts against them. With a sign-in that has no plan limits, such as an API key or a third-party provider, it shows the current session's cost and token usage.